**Q: I run our weekly sync and always end up with a page of notes full of to-dos. Is there something in the Atlassian MCP plugin that turns those into tickets with owners?**

The skill for that job is `/capture-tasks-from-meeting-notes`. It is one of the skills available in Atlassian MCP, the Claude marketplace plugin that connects Claude Code to Atlassian Cloud products such as Jira and Confluence. The skill does two things: it extracts the action items from your meeting notes, and it creates assigned Jira tickets from them. Your Atlassian Cloud account needs to be connected first. The plugin's listing also offers a plain-language prompt for this kind of work: "Create Jira tasks from these meeting notes".